# Study notes: how much model should a step use?

Agent designs differ in where they spend model capability. Several Claude Cookbook recipes mark out distinct positions on this question.

**No model at the decision step.** In "Content policy enforcement with Claude" (August 2026), the final verdict comes from a rule engine that makes no model calls. Two preparations make this possible. The written policy is compiled into deterministic JSON rules, and typed fields are extracted from the text and images under review. The resulting verdicts are auditable.

**A stronger model on call.** "Advisor: let a working agent consult a stronger model mid-turn" (July 2026) applies to Claude Managed Agents. A mid-tier model does the work, and an advisor entry in the roster lets it consult a more capable model without leaving the turn. Three implementation points follow:

- Consultations are read from the event stream.
- Their price is computed from the advisor thread's usage.
- The redacted delivery arm needs handling in the code.

**A frontier model with tuned settings.** "Cost Optimization on the Claude API" (August 2026) keeps agents on frontier models and aims at production cost. Its method is to apply one cost lever at a time, guided by evals. A companion guide, "Latency Optimization on the Claude API" (November 2026), tests each latency lever on a real eval to identify the fastest agent configuration that still meets an accuracy bar.

**Self-check**

1. In which recipe does the verdict involve no model call? Content policy enforcement.
2. What supplies the price of an advisor consultation? The advisor thread's usage.
3. What constrains the search for the fastest configuration? The accuracy bar.